Unsaved edits on any of a Linked billing app's tabs stop you from publishing it in the Claude Console, so save those before anything else (Claude Platform OAuth is in beta). Up to three prompts can then come up: a TXT record to add, followed by **Check** and, once **Proven** shows, **Continue**; a choice of connectors labeled **Include your connectors**; and a checkbox accepting the Linked Billing Beta Terms, which the dialog box calls the Linked Billing Terms. One button label begins and ends the process: **Submit for review**, first on the app's page and then in the dialog box.